On a platform team, Aisha wrote a `WorktreeRemove` hook, the team's own step for removing a session's worktree in Claude Code. One afternoon she deletes a background session and gets a `Worktree not removed` message.

That message reports an unfinished cleanup. Either Claude Code itself or her `WorktreeRemove` hook failed to complete the removal of the worktree, the separate checkout in which the session edited files.

Her first move is to secure the work. She pushes any commits she wants to keep and copies any files she still needs to another location. After that she does what the message says. The same steps apply to someone with no hook, since the message also appears when Claude Code was the one that didn't finish. Deleting from agent view (`claude agents`), which is in research preview, is done with `Ctrl+X` twice.